"It says Beta, so that tells me which guide to use, right?" The question comes from the technical lead of a language-learning app whose staff query lesson data through Claude.

The **Beta** badge is the wrong clue. When the page of an MCP tunnel in Claude Enterprise shows the banner "This is a beta tunnel", the prompt "Use connect tokens for this tunnel" or a **Beta token**, the migration path is chosen by that banner or token, not by the badge. The banner means replacing the tunnel. The prompt or token means an upgrade: the alpha-release upgrade for a `3.0.0-alpha` chart, or the regular one for release 3.0.0 or later.

In all of these cases the research preview checks come first. The lead confirms access to MCP tunnels, looks for a Tunnels API key that an Owner should revoke, checks the IP allowlist, and checks for a **Beta token**.